Retained content, for a Claude deployment in Microsoft Foundry that uses the "Hosted on Azure" hosting option, is stored by Anthropic on Azure infrastructure. The category includes content that Anthropic's safety systems have flagged for Anthropic to review. Processing takes place on the same infrastructure: under this option, Anthropic handles prompts and completions on Azure. These statements apply to deployments hosted on Azure specifically.